# Checklist: bringing an untouched Enterprise Grid workspace into Claude Tag

Use this list when a team asks for Claude in a Slack workspace that belongs to your Enterprise Grid but has never used Claude Tag. It applies to the Claude Tag API, a beta offered only to Claude Enterprise organizations. "Set up" means that Claude Tag holds a settings record for the workspace or channel.

1. **Confirm ownership.** An Enterprise Grid is Slack's grouping of several workspaces under one company. As long as your organization's connection to the Grid is active, every Grid workspace that no other organization has connected belongs to you as well.
2. **Don't search for a Grid object.** The API offers workspaces (`slws_` IDs) and channels (`slch_` IDs). It has no resource for the Grid and assigns it no ID.
3. **Expect `404` at first.** A workspace that you own only through the Grid answers `404` to three requests until it is set up: List Slack Workspaces filtered by its Slack ID, a list of its channels, and a lookup of one of its channels that isn't set up. That status alone doesn't show that you lack ownership.
4. **Collect two IDs from Slack.** Set Up Slack Channel requires Slack's own workspace ID and channel ID.
5. **Send Set Up Slack Channel.** The request works although the workspace has no record yet, and it creates that record as a side effect.
6. **Review the new workspace.** It arrives with no settings, so anything that the team expects at workspace level still has to be stored.
7. **Repeat the lookup.** Filter List Slack Workspaces by `slack_workspace_id` again. From this point the API handles the workspace the same way as any other.